**Detecting changed memories without downloading them**

Checking whether the documents in a memory store have changed does not require their text. A default listing from the Claude API's beta List Memories endpoint uses `view=basic`, which returns `content` as `null`, yet every memory in it still reports a hash and a size. A client can compare those values with ones saved from an earlier listing. The two fields, present under every view, are `content_sha256` and `content_size_bytes`.